Site reliability engineer Kofi is deploying a Claude Code sign-in and routing service on Amazon EKS. A teammate suggests creating a long-lived AWS access key and pasting it into the config so the service can call Amazon Bedrock.

The Claude apps gateway, which sits between Claude Code clients and the model provider, doesn't need a key in its file. A Bedrock upstream in `gateway.yaml` looks like this:

```yaml
upstreams:
  - provider: bedrock
    region: us-east-1
    auth: {}
```

An empty `auth` makes the gateway use the AWS default credential chain, which covers IRSA, an EC2 or ECS task role, environment variables and `~/.aws`. The credential should come from IRSA on EKS, an ECS task role or an EC2 instance profile rather than from static keys. Since Kofi runs on EKS, IRSA is his choice, and the teammate's access key is never created.